Before launch, a food manufacturer's developer tests the new upload filter for Claude using a blank Word file and sample IDs copied from a tutorial, then marks it done. Recipe documents are what it is supposed to catch.

Two gaps remain. First, an Inference hooks label rule (file checks are in beta, for Claude Enterprise) should be tested with files the organization itself labeled before anyone relies on it, so real recipe documents belong in the test. Second, a Microsoft Purview sensitivity label is only text inside the file. Anyone who can edit the document can change or strip it, so the rule on the AI security server catches someone uploading a recipe by mistake, not a member determined to get around it. For that reason, the server shouldn't allow a file only because no label was found in its file frame.